Claude Platform on AWS is the only cloud platform, apart from the Claude API itself, that lists Managed Agents support for classifier refusals, and that support is in beta. Classifier refusals are the responses produced when a safety check declines a request. Amazon Bedrock, Amazon Bedrock (bedrock-runtime), Claude Models on Google Cloud (Anthropic managed and Google managed) and Microsoft Foundry (hosted on Anthropic and hosted on Azure) list the Messages API alone.